**`messages.Add(new BetaAssistantMessageParam { ... })` after compaction (C#, beta)**

This statement appends Claude's entire beta reply to the conversation history as a single assistant turn. `resp` is the `BetaMessage` returned by `client.Beta.Messages.Create`, and `messages` is the list sent in the next request. The `Select` call wraps the JSON of each response block in a `BetaContentBlockParam`, so thinking blocks and compaction blocks go back to the Claude API intact. The LINQ methods need `using System.Linq;`.

```csharp
using System.Linq;

messages.Add(new BetaAssistantMessageParam { Content = resp.Content.Select(b => new BetaContentBlockParam(b.Json)).ToList() });
```